**Asking an MCP server to stop a running task**

Suppose a Model Context Protocol (MCP) client called a tool, received a task handle instead of a final result, and no longer wants the work done. Sending `notifications/cancelled` is the wrong move: SEP-2663, the Final Extensions Track proposal for the Tasks Extension created 2026-04-27, says that notification MUST NOT be used for tasks. The client states its intent with a request that names the task by its `taskId` string, and that request's method is `tasks/cancel`.

```json
{
  "jsonrpc": "2.0",
  "id": 4,
  "method": "tasks/cancel",
  "params": {
    "taskId": "786512e2-9e0d-44bd-8f29-789f320fe840"
  }
}
```